# Five mistaken beliefs about Claude and hallucinations

A hallucination is generated text that is false or that contradicts the context given to the model. Developers building on the Claude API sometimes hold these beliefs about it.

**"A good enough prompt removes the problem."** No technique does. The recommended ones bring hallucinations down significantly, yet some can remain. Always validate critical information, especially ahead of a high-stakes decision.

**"Letting Claude say it doesn't know just weakens the product."** Explicit permission to admit uncertainty can drastically cut false information. A prompt for analyzing an acquisition report, for instance, can tell Claude to reply "I don't have enough information to confidently assess this." when it is unsure of some aspect or the report omits something necessary.

**"With a long document, pasting it in and asking the question is all there is."** For documents over 20k tokens, ask Claude to pull out word-for-word quotes before it starts the task. Its response is then grounded in the actual text.

**"Citations are decoration."** They serve two purposes. When Claude cites quotes and sources for each claim, a reader can audit the response. Claude can also be asked to go back after generating a response and locate a supporting quote for every claim, and it must retract any claim for which it finds none.

**"If two runs of one prompt differ, just keep the nicer one."** The difference is information. Best-of-N verification means running Claude through the same prompt multiple times and comparing the outputs. Inconsistencies among them could indicate hallucinations, so the points of disagreement are worth checking.